Google Cloud Marketplace (https://console.cloud.google.com/marketplace) holds the subscription for Claude Models on Google Cloud (Anthropic managed), the offering in which Anthropic runs the Claude API and you reach it through your Google Cloud project. You purchase the subscription there by finding the **Claude Models on Google Cloud (Anthropic managed)** listing and clicking **Subscribe**, which requires permission to purchase in Marketplace on your billing account. Afterward, you go back to Marketplace whenever you need to manage that subscription or its billing.